**My Managed Agent uses an MCP server with lots of tools, and the defaults suit nearly all of them. Can I treat just one tool differently?**

Yes. The beta Claude Managed Agents API has a per-tool override, `BetaManagedAgentsMCPToolConfigParams`. You identify the tool with `name`, which is required and must be 1-128 characters long. Two optional fields then override the `default_config` setting for that tool: `enabled`, which says whether the tool is on, and `permission_policy`, which sets its permission policy. Both also accept null. This override turns off one tool, shown here with an example name:

```json
{
  "name": "example_tool",
  "enabled": false
}
```